# How to Provision the Claude Desktop `.msix` Across a Windows Fleet

These steps apply to administrators who deploy Claude Desktop on Windows for Claude for Government.

**1. Let Windows accept the package.** Windows policy must permit trusted app packages to install from outside the Microsoft Store. Check whether your security baseline configures **Allow all trusted apps to install**, which is the `ApplicationManagement/AllowAllTrustedApps` policy. If it does, set the policy to enabled. You do not need to turn on Windows Developer Mode.

**2. Pick an install route that has administrative rights.** The package registers a Windows service that is used by Cowork, the agentic workspace in Claude Desktop. For that reason an install started by a standard user fails, and anyone who installs the app personally must be a local administrator.

**3. Provision for all users.** Install the package machine-wide in one of two ways:

- Have a management system, such as Intune or Configuration Manager, provision it for all users from the system account.
- Open an elevated PowerShell session and provision it with `Add-AppxProvisionedPackage` or the equivalent DISM command.

**4. On Intune, use Anthropic's scripts.** Anthropic publishes install and detection scripts at `https://downloads.claude.ai/releases/enterprise/intune/Claude-Intune-README.md`. They deploy the `.msix` as a Win32 app, so that Intune continues to report Claude Desktop as installed after the app updates itself.

The Windows deployment guide at `https://support.claude.com/en/articles/12622703-deploy-claude-desktop-for-windows` covers downloading and distributing the package.